Archiving locks away a workspace's files and message batch results and detaches its bucket, so a platform on Claude Platform does two things ahead of it: first halting requests and closing Safety Cases, then downloading or deleting files and results. After every linked workspace is archived, an attached bucket adds a 3-hour wait. Only then comes the final call, the delete request for the Enterprise Frontier Safeguards (EFS) customer's user profile.